Before handing over his prompt-screening service, a developer at a ski resort operator lists his open questions. What happens if the service fails? Will it see Claude's tool calls? Can it be tried out first? He has been searching his own code for places to settle them.

In a Claude Enterprise organization, these are part of configuring Inference hooks. The organization sets up and tests its AI security server (the HTTPS service that gives allow or deny verdicts), chooses what to check, chooses how failures are handled, and enforces verdicts.

For what to check, **Check prompts and tool calls** is on by default, and `tool_call` events also need **Validate tool calls**. **Check files** turns on file checks, a beta covering only some claude.ai uploads. The verdict timeout is configurable and defaults to 5 seconds. An Owner or Primary owner makes these choices, because they require `organization:manage` in claude.ai.